A new hire at a game studio clones the repository and starts Claude Code. He gets asked to approve commands his colleagues run freely, and the team's plugins are missing, yet the blocked commands are already blocked.

This pattern means he hasn't trusted the folder yet. In the shared project file `.claude/settings.json`, four things wait until each teammate trusts the folder: `permissions.allow` rules, `permissions.additionalDirectories`, `extraKnownMarketplaces`, and most `env` values. Before that, prompts keep appearing and plugins from a marketplace declared in the file aren't delivered.

Rules of the `deny` and `ask` kinds don't wait, which is why the restrictions worked from his first session. Once he trusts the folder, the waiting settings apply to him. Trust is given per person, so a colleague having done it doesn't cover him.